# A pairing session on Slack secrets in Claude Managed Agents

**Junior:** My agent has to post to Slack with `curl` from the `bash` tool. Which vault credential do I create?

**Senior:** A vault, the credential store that Anthropic manages, takes three types. Two of them, `mcp_oauth` and `static_bearer`, are for MCP servers and are keyed by `mcp_server_url`. You aren't using an MCP server, so you want `environment_variable`, keyed by `secret_name`. It suits CLIs, SDKs and direct `curl` calls that authenticate through an environment variable.

**Junior:** So the agent's shell holds my token?

**Senior:** It holds an opaque placeholder under that variable name. The real value is swapped in at egress, once the request has left the sandbox, and only for requests to the credential's allowed hosts.

**Junior:** Then I'll vault my incoming-webhook URL.

**Senior:** That one can't be vaulted. Its secret sits in the URL path, and substitution touches headers and body only. Call `chat.postMessage` with a bot token in the `Authorization` header instead.

**Junior:** Are there other clients that break?

**Senior:** The client must send the secret verbatim in the request. If it doesn't, this credential type isn't a fit.

**Junior:** We may move to a self-hosted sandbox next quarter.

**Senior:** Self-hosted sandboxes don't support `environment_variable` yet. There you register a custom tool: the agent emits an allowed `agent.custom_tool_use` event, your orchestrator makes the call with a credential it already holds, and it returns `user.custom_tool_result`. Don't paste the key into the system prompt or a user message, because it would persist in the session's event history.